Three occasional abilities are planned for a property-maintenance assistant: a warranty lookup built into the product, tools that landlords configure while chatting, and operating a contractor's web portal through the browser use tool. With the Claude API beta `inline-tools-2026-09-15`, they are not all handled the same way.

The warranty lookup is known at the first request, so it belongs in `tools` with `defer_loading: true` and is shown later by reference. The landlords' tools are new or changed mid-conversation, so each is defined by value: an appended `role: "system"` message carries a `tool_addition` with the full entry in `definition`.

The browser use tool is an exception, as is the computer use tool. During the beta, neither can be defined in a message. Declare them in `tools` and add them by reference. At least one tool in `tools` should stay non-deferred.